The Redacta plugin, listed on the Claude marketplace, works by substitution: it finds patient identifiers and personal data in text and puts labelled tokens in their place. A token here is a stand-in for the removed value. The listing gives the reason for this replacement, which is that the resulting text "can be safely shared or processed by AI." That safety claim is the listing's own.